Scrolling through the prompt of her wine-pairing app takes a full minute, and the developer wonders whether cutting it down would get Claude API responses to diners sooner.

Three questions settle it. What does the prompt hold? What could be removed? And which part of the wait would a shorter prompt actually move? The last one is easy to skip, yet it determines whether the trimming addresses the delay that diners notice.

`/claude-api latency-optimize` works through these for her code under its Input tokens lever. Where the prompt text itself turns out to be the lever, it also runs the `prompt-audit` subcommand on that prompt, read-only, and folds the findings into the answer. Each suggested cut stays a proposal until the project's eval shows quality held and a measurement shows the wait fell on her workload.